**Can Claude ask for a fresh shell, and what should my Python code do if it does?**

Yes. With the Claude API's bash tool, a `tool_use` block can carry `restart` in its input, and then no command needs to run. Anthropic's Python example checks for it first, where `content` is the block and `bash_session` is your persistent shell object:

```python
if content.input.get("restart"):
    bash_session.restart()
    result = "Bash session restarted"
else:
    result = bash_session.execute_command(content.input.get("command"))
```

The method on the session class kills the shell, waits for it to exit and runs the constructor again to launch a new one:

```python
def restart(self):
    self.process.kill()
    self.process.wait()
    self.__init__()
```

Return "Bash session restarted" as the `tool_result` content. The new session starts clean, without the old working directory, environment variables or running processes.